Tapping "Get Pro plan" in Claude for Android does not by itself finish a Claude Pro sign-up, since the in-app purchase still has to be completed. One step remains, whether the user came from the "Want more Claude?" card or the "Claude Pro" card in Settings. That last step is to follow the payment instructions.